**Q: I'm new to Anthropic's small-business plugin. When report-builder writes up my numbers in chat, is there a set layout?**

Yes. The skill's output template gives Claude this format:

```
## <Report name> — <period>

<One sentence: the single most important thing this report says.>

**<Metric 1>** — <value>, <delta versus comparison>
**<Metric 2>** — <value>, <delta versus comparison>
**<Metric 3>** — <value>, <delta versus comparison>

### What stands out

- <Finding, naming the specific record or group and the number>
- <Finding>
- <Finding>

### Worth a look

- <Anything that needs a decision, with the suggested next step>

<Workbook attached. Tabs: summary, one per metric group, raw data.>
```

A delta is the change against the comparison figure. Findings go under "What stands out", anything needing a decision goes under "Worth a look" with a suggested next step, and the last line lists the tabs of the attached workbook.